Employees at an economic development office each have their own account in a project tracker. Sofia, the tenant administrator, wants Claude to use each person's login instead of one shared token. The vendor tells her that apps can register themselves with its sign-in provider.

That ability is called dynamic client registration, and it points to **OAuth (members sign in)** in Claude for Government. This is an **Authentication** option for a connector, the link between Claude and a service's Model Context Protocol (MCP) server. Each member signs in on first use, and their tokens stay on their own machine. Sofia goes to **Settings > Config**, opens the **Connectors** card, clicks **Add connector** and selects it. The option stores no secret, so members can't connect if the provider requires a client secret. For a provider that has the administrator create an app first, the choice is **OAuth (pre-registered app)**.